An event planner's MCP server describes its weather lookup to the model in a long system prompt and then parses the reply by hand. Amara, who inherited the code, wants a structured description instead.

In Model Context Protocol sampling, where a server asks the client for an LLM generation, tools are declared in the `tools` array of the `sampling/createMessage` request. Each definition has a `name`, a `description` and an `inputSchema`:

```json
{
  "name": "get_weather",
  "description": "Get current weather for a city",
  "inputSchema": {
    "type": "object",
    "properties": {
      "city": {"type": "string", "description": "City name"}
    },
    "required": ["city"]
  }
}
```

These definitions are scoped to that request and need not match registered tools. The client must have declared `sampling.tools`. Because sampling is deprecated as of protocol version `2026-07-28`, new implementations SHOULD NOT adopt it, and Amara's server SHOULD migrate to LLM provider APIs directly.